**Q: If I list plugins with the Claude organization API, I'll also see the ones people keep in their personal marketplaces, right?**

Yes. In the Claude platform's beta organization Plugins API, List Plugins returns the Plugins created under the organization, and that covers two places: the organization's own plugin marketplaces and members' personal plugin marketplaces. Results come back newest first.

```
GET /v1/organizations/plugins
```

When you already know which Plugin you want, skip the list and call Get Plugin, which retrieves a single Plugin by its ID:

```
GET /v1/organizations/plugins/{plugin_id}
```